Code sessions in Claude Desktop changed in v6.28899.2 (2026-11-19) to start without environment variables that can change how Claude Code loads. People who had already saved such variables get guidance from the environment editor. It names each saved variable of that kind and says where to move it, since sessions no longer receive it at start.